# Code review: a merge gate built on the Claude Code Review check run

A teammate proposed this CI step for a GitHub repository where the managed Code Review service is turned on. It is meant to block merges when Claude reports bugs.

```bash
text=$(gh api repos/OWNER/REPO/check-runs/CHECK_RUN_ID --jq .output.text)
n=$(echo "$text" | grep -o '"nit":[0-9]*' | cut -d: -f2)
[ "${n:-0}" -gt 0 ] && exit 1
exit 0
```

**Wrong key.** The script gates on `nit`, which counts minor issues. Bugs worth fixing before merge have the severity Important, and their key is `normal`. Fail when `normal` is above zero. The third key, `pre_existing`, counts bugs older than the pull request.

**Whole text is searched.** The counts live in the severity line, an HTML comment such as `<!-- code-review-severity: {"nit":1,"normal":2,"pre_existing":0} -->` on the first line of `output.text`. Parse only that line, since lines further down can contain file names from the pull request.

**Absence becomes zero.** `${n:-0}` passes the job when the severity line is missing. A missing line is no verdict and must not be read as zero findings.

**The title is never read.** Fetch it before the counts:

```bash
gh api repos/OWNER/REPO/check-runs/CHECK_RUN_ID --jq .output.title
```

Then decide in this order. A title beginning `Code review not repeated` means that an earlier result was kept with Important findings still open, and the severity line is omitted, so fail. A title ending `no new changes` passes without a look at the counts. After those two, test `normal`.

**PR Steward's pushes are ignored.** PR Steward can push its own fix for an Important finding. Under `Code review skipped: PR Steward's own push`, the counts are copied from the last review and miss any problems in the commits that were skipped. Fail on this title if those commits must be reviewed before the merge.